**Automated sync during a Managed Agents database restore**

Automated sync in a deployment tool such as Argo CD must be turned off before you restore the database of a self-hosted Claude Managed Agents server. Left on, it can undo your changes and restart the components that you stop for the restore. Two conditions must both hold before you enable the sync again: everything is running again, and the tool's own deployment definition matches what you actually deployed.